Amara works the helpdesk at a property management company. Requests pile up, replies are overdue, and new tickets often arrive filed under the wrong service or with no sensible priority.

Her helpdesk runs on LogMeIn Resolve, and the Resolve connector for Claude is meant to move tickets forward. According to its marketplace listing, it can read the ticket queue, draft updates, and open tickets with the right service and priority already set. Its helpdesk tools include:

- `create_helpdesk_ticket`
- `add_helpdesk_ticket_comment`
- `get_helpdesk_ticket`
- `get_helpdesk_ticket_history`
- `get_helpdesk_services`

Amara can ask Claude in plain language to go through the queue, draft an update for an overdue request, or open a new ticket. The listing says read actions never change data, and that creates and updates are hers to approve.